**Q: Last time I looked, the built-in GitHub connector in Claude Desktop wouldn't work without registering an OAuth app. Is that still mandatory?**

Not in Claude Desktop 20.10192.0 or later. For a deployment on third-party inference, you can skip registering a GitHub OAuth app and leave `clientId` out of the local connector's `managedMcpServers` entry. Users then connect with their GitHub CLI sign-in:

```json
{
  "name": "GitHub",
  "server": "github"
}
```

Update your devices before you push this entry. An earlier version requires `clientId` and doesn't load an entry without it. Registering an app still makes sense if you want to limit the token's access, approve or audit Claude's access separately in GitHub, or reach a GitHub Enterprise Server address that has a port.